`event:` and `data:` are the two lines that make up each Server-Sent Event (SSE) in a streamed Claude Messages API response. The first gives the event's name, and the second holds JSON whose `type` repeats that name.

```
event: content_block_stop
data: {"type":"content_block_stop","index":0}
```

For a text response, the names come in this sequence: `message_start`, `content_block_start`, `content_block_delta`, `content_block_stop`, `message_delta` and finally `message_stop`.